**My tool hook runs a slow check. I remember Claude Code's timeout for these being 60 seconds, so do I have to squeeze it under a minute?**

The 60-second figure is out of date. Claude Code 2.1.3 (January 9, 2026) changed the tool hook execution timeout from 60 seconds to 10 minutes. With that change, a tool hook needing two or three minutes fit inside the limit, while under the earlier timeout it would have run over. A timeout still applied after the change; it was simply ten times longer. If you still see a one-minute cutoff, run `claude --version` and check whether the installation is older than 2.1.3.